A Go project that has not moved to the `/v2` module path can still call the Anthropic-operated Claude API on Google Cloud. It runs `go get github.com/anthropics/anthropic-sdk-go`, needs v1.83.0 or later, and takes the package from the matching path:

```go
import "github.com/anthropics/anthropic-sdk-go/googlecloud"
```

Pasting in the `/v2/googlecloud` import while the other imports remain on the bare path stops the code from compiling. The imported `googlecloud` package holds the beta client for Claude Models on Google Cloud (Anthropic managed).